`Couldn't load cloud sessions` appears in the Claude Code session picker when you run `claude --teleport` without a session ID and lack a valid claude.ai sign-in, for example because you use an API key or a Console sign-in. Before Claude Code v2.1.328, the same message read `Couldn't load Claude Code sessions` or `Error loading Claude Code sessions`. Run `claude auth login` to sign in with your claude.ai account, then retry.